**Share or publish? Choosing how to distribute a Claude plugin**

Members of Claude Team and Enterprise organizations have two ways to hand out a plugin (a package of skills, connectors and sub-agents) that they uploaded or created in Customize. The main difference is who controls the plugin afterward.

*Share it when you want to stay in charge of it.* Sharing gives the plugin to specific people, or to groups on Enterprise plans, and it requires plugin sharing to be on for your organization. Recipients get a view-only plugin that they can enable and use but not edit; for changes they have to ask you or build their own version. Your updates reach them automatically at next use. You can also take the plugin back: click "..." next to it, select "Share," then click the "x" next to the person or group, and it disappears from their list immediately. If you delete the plugin, everyone you shared it with loses it, and a member who leaves the organization loses access automatically.

*Publish it when the organization should have it.* Publishing submits the plugin to the organization's library so that anyone in the organization can install it, and the organization manages it from then on. Where no review is required, it goes to the library and is available for everyone to install. With security scanning turned on, other people won't see it listed until it passes the scan, which usually takes a few minutes.

*Compare how updates travel.* A published plugin is updated by publishing it again. The new version goes through the same review as the first, and everyone using the plugin keeps the approved version until the update is approved.